Conversations in the Claude Agent SDK for TypeScript are identified by UUIDs that are generated automatically. A developer who prefers to choose the identifier, such as one that the application has already created for the conversation, can pass a custom UUID instead. The option that carries it is named `sessionId`, and it was introduced in version 0.2.33 of the SDK.

```ts
sessionId: '7c9e6679-7425-40de-944b-e07fc1f90ae7'
```